A C# kiosk assistant for a climbing gym keeps its answers to a sentence or two, so the output limit was set very low. In long staff-training chats, the automatic summary now stops mid-sentence, and sometimes it isn't there at all. No exception was thrown.

One possible cause is that low limit. Under threshold compaction, the beta Messages API feature (`compact_20260112`, header `compact-2026-01-12`) that summarizes older context at a token threshold, the request's `max_tokens` caps the summary too. When it is too small, the summary can be cut off or missing, and the API returns no error. The fix is to raise it. The C# and Go SDKs call the setting `MaxTokens`; Java and PHP call it `maxTokens`. On Claude Opus 5.6, which writes long summaries, use at least 16,000.